Nothing ever leaves the `tools` array in a Claude API conversation that depends on preserved thinking, the check that ties each thinking block to the system prompt, tools and messages before it (Claude Mythos 5.2, Opus 5.5+ and Claude Haiku 5.5 are among the models with it). If the service behind a tool shuts down at turn twenty, the definition is still replayed. The application returns a normal "not available" error for any further call and signals the withdrawal by appending a `role: "system"` message containing a `tool_removal` block, under beta `mid-conversation-tool-changes-2026-07-01`.